`allowedEgressHosts` is the key that sets the agent egress allowlist in Claude Desktop on third-party (3P). It controls which hosts the agent's web-fetch and shell tools can reach. This allowlist is one of two independent network boundaries; the other is the perimeter firewall, through which the corporate network controls what the device itself can reach. Listing a host in the key doesn't open the firewall, so a host that the firewall blocks remains unreachable even when the key allows it.